To reduce how often credentials refresh, the platform team behind a farm-equipment manual chatbot set its identity tokens to last a full working day. The chatbot now gets `401` `authentication_error` from the Claude API, with `jwt_lifetime_too_long` shown on the Claude Console's **Authentication events** tab.

These tokens are JWT-SVIDs, JSON Web Tokens that Idira Secure Workload Access (SWA) issues and that Workload Identity Federation exchanges for Anthropic access tokens. By default, Anthropic rejects a JWT-SVID that lasts longer than `3600` seconds.

There are two fixes, one on each side of the exchange:

- In SWA, lower the trust domain's `jwt.token_ttl` to `3600` seconds or less.
- In the Claude Console, raise the federation issuer's maximum lifetime.

To see the current lifetime, decode a JWT-SVID where the chatbot runs and subtract its `iat` claim from its `exp` claim.